Marta writes technical manuals and keeps a Claude Code skill for style checks in `.claude/skills/style-check/SKILL.md`. She copied a title from a word processor into the `name:` line of the file's frontmatter. Now the `/` menu doesn't show that title, and typing it does not run the skill.

The pasted text carried a no-break space, one of the characters Claude Code refuses in a frontmatter `name`. Zero-width spaces, doubled spaces, `<` and `>` have the same effect. When refused characters appear only in the frontmatter `name`, the skill still loads, but Claude Code neither lists the `name` value in the `/` menu nor accepts it as a way to invoke the skill.

Her folder name is clean, so it needs no rename. She edits the `name:` line to remove the offending characters:

```yaml
---
name: style-check
description: Check a draft against the house style
---
```